Shell scripts that handle Claude API resources can pipe `ant` CLI results straight into standard tools like `head` and `xargs`, since the CLI is designed to compose with them. A convenient form for such pipelines is a plain list of IDs, unquoted and one per line. Any list endpoint gives that form when you add `--transform id --raw-output`, as in this listing of Claude Managed Agents agents:

```bash
ant beta:agents list --transform id --raw-output
```